**Subcommands for employment-legal's matter-workspace?**

There are five. The matter-workspace skill, in the employment-legal plugin of Anthropic's claude-for-legal repository, keeps each client engagement's context in its own workspace, named by a slug (a short identifier):

```
/employment-legal:matter-workspace new <slug>
/employment-legal:matter-workspace list
/employment-legal:matter-workspace switch <slug>
/employment-legal:matter-workspace close <slug>
/employment-legal:matter-workspace none
```

`new` creates a matter workspace, runs a short intake and writes `matter.md`. `list` shows the matters with their status and an active flag. `switch` sets the active matter, and `close` archives one. `none` detaches from any active matter, leaving work at practice level only. The skill's argument hint is `<new | list | switch | close | none> [slug]`.